**Is it safe to assume a customer is still linked until Anthropic tells us otherwise?**

No, because that notice never comes. When a customer unlinks your Linked billing app (Claude Platform, beta), you receive no webhook event and no email. Your app has to check periodically whether customers are still linked, so decide how often it does that.

Communication toward the customer is your job too. Anthropic doesn't guarantee that an email is sent or delivered. Whenever you unlink a customer, tell them directly. Likewise, confirm a successful link inside your own product, and don't count on an email from Anthropic to tell them that they're linked.